# Which mouse action fits? A computer use decision guide

The Claude API's computer use toolset, `computer_toolset_20260801`, splits mouse control across several member tools that Claude requests and your application executes. Knowing which member covers which gesture helps when implementing handlers or writing example calls.

**To click**, use `left_click`, `right_click`, `middle_click`, `double_click`, or `triple_click`. All five accept an optional `coordinate: [x, y]` and act at the current cursor position when it's absent. An optional `text` lists modifiers to hold: `shift`, `ctrl`, `alt`, `super` (the Command or Windows key), or a combination joined with `+`, such as `ctrl+shift`.

**To hover**, use `mouse_move` with `coordinate: [x, y]`. The pointer moves and nothing is clicked.

**To drag between two points**, use `left_click_drag`. It presses at `start_coordinate`, moves to `coordinate`, and lets go; `text` can add modifiers.

```json
{
  "type": "tool_use",
  "id": "toolu_01Ed6j9VnA3yPw5rB8cQ2gSe",
  "name": "left_click_drag",
  "toolset_name": "computer",
  "input": { "start_coordinate": [200, 300], "coordinate": [600, 300] }
}
```

**For a drag that `left_click_drag` can't express**, position the cursor with `mouse_move`, then use `left_mouse_down` and `left_mouse_up`. Both take `{}` and press or release wherever the cursor currently sits.

**To scroll**, use `scroll`. It takes `scroll_direction` (`"up"`, `"down"`, `"left"`, or `"right"`) and `scroll_amount`, counted in wheel clicks. A `coordinate` is optional, with the cursor position as the fallback, and `text` can hold modifiers.

**To look without touching anything**, `cursor_position` reports the pointer's `[x, y]` as text and `screenshot` returns the whole display as an image. Each takes an empty input, `{}`.